After a colleague got per-developer spend reports working through a proxy, a university IT administrator copied one line from that setup into her own Claude apps gateway, which talks straight to the Anthropic API. Now her gateway won't start.

The line was `forward_user_identity: true`, an upstream setting in `gateway.yaml` that tells the receiving server which developer sent each request. An upstream is a destination for inference, and its `base_url` is the Anthropic API by default. With the setting on and `base_url` at the Anthropic API, the Claude apps gateway refuses to start.

She can remove the line, or point `base_url` at a proxy that her team operates. The setting belongs only on such an upstream, because the gateway sends developer emails to whatever server `base_url` names. It requires a gateway running Claude Code v2.1.233 or later.